**Which credential does the Claude Academy enrollments endpoint expect? All I have is the Developer API key from our app's backend.**

That key won't get you in, and neither will a Console Admin API key. Enrollments, the records of which courses your organization's members have signed up for in Claude Academy, are read through the Admin API with this request:

```http
GET /v1/organizations/academy/enrollments
```

It accepts an active Enterprise Admin API key that carries the `read:academy` scope. Where the key was made matters too: create it in claude.ai, inside the Claude Enterprise organization whose enrollments you want to read.